**Finding one setting's value in the Compliance API response**

Each enforced setting that Anthropic's Compliance API reports for an organization arrives as its own small object with three parts: `name` identifies the setting, `value` holds its state, and `type` says what kind of setting it is. One such object looks like this:

```json
{"name": "access_transparency_enabled", "value": true, "type": "boolean"}
```

A setting that administrators have no power to change is left out, unless it reports a compliance arrangement with Anthropic. The Get effective organization settings endpoint returns these objects in the array named `settings`.